**Admin questions about personal connectors in Claude Tag**

Claude Tag is Anthropic's beta product for adding Claude to a Slack channel. Personal connectors, announced on September 24, 2026, let Claude use tools from a member's own Claude account for requests that the member makes in a channel.

**Which plans have them?**
At the time of the announcement, the rollout was under way on Team plans, and Enterprise plans were to follow.

**Is there anything to install?**
No. A member asks @Claude in a channel. The first time one of that member's requests needs one of their connectors, Claude asks them, and then it uses the connector in the thread.

**What governance choices does an admin have?**
Anthropic describes three. An admin can give access to a shared set of tools under an agent identity. Alternatively, channel members can be limited to personal connectors only, so that existing role-based access applies. The third route is to decide tool by tool.

**Can an admin insist that responses are checked before they post?**
Members can review each response first, or use auto mode, which posts automatically unless Claude determines there is sensitive content needing their review. Anthropic said on September 24, 2026 that admins on Enterprise plans will be able to require review for everyone.

**Where is the activity logged?**
Everything Claude does through a member's connector shows up in that tool's own log under the member's account, the way direct-message work does. The channel's own work stays under its service account, which Anthropic describes as "the one your security team already follows."